**The stop-sequence sentinel pattern**

The stop-sequence sentinel pattern on the Claude API pairs a prompt instruction with a request parameter. A sentinel is a marker string, such as `<CANNOT_REVIEW>`. You instruct the model to emit it the moment it detects that it can't proceed, and you register the same string in `stop_sequences`. Generation halts when the sentinel appears, so Claude doesn't spend output tokens explaining the failure.